**Q: Re-adding hosts after a certificate option change on a Claude Enterprise MCP tunnel. Which install do they get added from?**

The second install, the one with the new certificate option, is the first host for added hosts from then on. That applies to two groups. One group is the hosts that you move over from the first install by removing them and adding them again. The other is the hosts that you removed earlier in the change, either to stay within three tunnel clients or to clear the way for early removal of the first install.

Add the earlier-removed hosts back only if the second install has passed the setup page's tool call test.